**Platform questionnaire, completed: Claude Models on Google Cloud (Google managed)**

An architecture board sends the same form for every platform it evaluates. These are the answers for the Claude offering that Google operates in Agent Platform.

**1. Core interface.** The Messages API is supported.

**2. Additional capabilities.** Prompt caching, thinking, citations and structured outputs are supported. Two more come with conditions: Resumable Messages is in beta, and fast mode works on supported models only.

**3. Is item 2 complete?** No. For a feature not named here, consult that feature's documentation page, which shows whether this offering supports it.

**4. Tools for agents.** Tool use is supported, including six named tools: web search, browser use, computer use, Bash, text editor and memory.

**5. Can requests be pinned to one region?** Yes, through a regional endpoint. The host takes the form `{region}-aiplatform.googleapis.com`, with a value such as `"us-east5"` or `"europe-west1"`, and requests go to that region alone. This type is meant for single-region data residency or strict compliance mandates.

**6. Limits on item 5.** Regional endpoints serve nothing newer than Claude Sonnet 4.6; later models need a global or multi-region endpoint. On Claude 4.5 and later models, regional pricing is 10 percent higher than global, a premium that reflects the infrastructure cost of dedicated regional capacity.

**7. Purchasing options.** Pay-as-you-go traffic works on all three endpoint types (global, multi-region, regional). For provisioned throughput there is no blanket answer. Open the page for the specific model from Google Cloud's "Anthropic's Claude on Google Cloud models" and read which endpoint types offer it.